# Questions and Answers on FHIR Transactions in the fhir-developer Skill

**Where does this guidance come from?**
It comes from `references/bundles.md`, a file of the fhir-developer skill that contrasts batch bundles with transaction bundles. The skill ships in Claude for Healthcare, Anthropic's experimental plugin in the anthropics/healthcare repository on GitHub, and addresses FHIR API development: R4 resources, SMART authorization and endpoint patterns.

**Does the position of an entry decide when it runs?**
According to the reference, it does not. A transaction's entries are handled in a fixed sequence by method:

1. DELETE
2. POST
3. PUT/PATCH
4. GET

A GET listed first would still be processed after the DELETE, POST and PUT/PATCH entries. The stated benefit is that references work correctly within the transaction.

**How can one new resource refer to another created in the same transaction?**
The target entry receives a temporary `fullUrl` in the `urn:uuid:...` form, and the other entry cites that value. In the skill's example, the Patient entry has `"fullUrl": "urn:uuid:patient-1"`, and the new Observation contains:

```json
"subject": {"reference": "urn:uuid:patient-1"}
```

**What happens if one entry is invalid?**
The server returns HTTP 400 Bad Request and rolls back the entire transaction. The body is an OperationOutcome, a resource that lists the issues found.

**How does the client find the faulty entry?**
The issue's `expression` points to it. When `Observation.status` is missing, the example issue has severity `error`, code `required`, the `diagnostics` message "Observation.status is required" and the expression `Bundle.entry[1].resource`.